Two front-desk staff open the same patient record, and both save changes. The second save silently overwrites the first. Rosa, the clinic's developer, wants the server to refuse a write that is based on an old copy.

The technique is optimistic locking, which the fhir-developer skill in Anthropic's Claude for Healthcare plugin describes under FHIR conditional operations. It relies on the `If-Match` header. The server returns an `ETag` header of the form `W/"{versionId}"`, and the client sends a version value with its request:

```
If-Match: W/"1"
```

If that value does not match, the server returns `412 Precondition Failed`. The skill is explicit that 400 is the wrong code for this case. With the check in place, the second staff member's save gets a 412 instead of replacing the first person's edit.